**`stop_sequences=["</summary>"]` and the `<summary>` split**

The `stop_sequences=["</summary>"]` argument is half of the Claude Cookbook summarization guide's method for extracting a clean summary in Python. The prompt says "Do not preamble. Wrap your entire summary in <summary></summary> tags." The stop sequence trims the closing tag from the reply, and a string split then drops everything up to and including the opening tag. In this code, `get_text` is the notebook's helper for the reply text, and `model` defaults to `claude-sonnet-5-5`:

```python
response = client.messages.create(
    model=model,
    max_tokens=max_tokens,
    system="You are a legal analyst specializing in real estate law, known for highly accurate and detailed summaries of sublease agreements.",
    messages=[{"role": "user", "content": prompt}],
    stop_sequences=["</summary>"],
)
return get_text(response).split("<summary>", 1)[-1].strip()
```